**Errors that mean a plugin path leaves the plugin root**

Three messages in Claude Code point to the same kind of mistake in `plugin.json`:

- `<component> path escapes plugin directory: <path>`, in the **Errors** tab of `/plugin`
- `Path contains ".." which could be a path traversal attempt`, from `claude plugin validate`
- `path not read`, for an `mcpServers` or `lspServers` file given by an absolute path or one with `..` in it

A `..` segment is the usual cause, and a path that resolves beyond the plugin root isn't loaded. The requirement behind this is called containment: component paths have to stay inside that root.